`/call-prep` is one of the skills in the Sales plugin for Claude Cowork. It gets a seller ready for a sales call by assembling three things: context on the account, research on the people attending, and a suggested agenda. It sits in the same plugin as `/pipeline-review`, which analyzes pipeline health rather than preparing for a single call.